A first-time user who has not yet run pip can still start M5Stack onboarding, because missing dependencies are caught at launch. An absent `esptool` triggers an offer to install it, and so does an absent `pyserial` when the vendored copy in `scripts/vendor/` was removed. Answering `Y` or pressing Enter runs `python -m pip install --user <missing>` and checks the result; in a venv, `--user` is omitted so the package lands in that venv's site-packages. With piped stdin or in CI, only a manual-install hint is printed. This is the preflight in `onboard.py`, from the m5-onboard skill of Anthropic's cwc-makers plugin.